Data problems under the hood, not invented answers, explained the suspected hallucinations that people reported, according to Chase Adams, VP of AI Engineering at Rocket Money. His statement covered beta users up to the time he spoke with Anthropic: "We haven't had any meaningful hallucination patterns with our beta users so far." The product in question was Rowan, the text-message financial assistant built with the Claude models Haiku 4.5, Sonnet 5 and Opus.